**Q: How can I tell whether Claude Enterprise actually matches our directory after a SCIM sync?**

Claude Enterprise gives admins two ways to check whether membership and groups are current:

- **Export your member list.** Go to Organization settings > Members and click "Export CSV" to download the current view of your membership.
- **View the WorkOS integration's record.** Go to Organization settings > Organization and access and click "Manage SCIM" to see what WorkOS currently holds for your organization. WorkOS is the integration that receives updates from your identity provider.

If a recent directory change hasn't appeared yet, remember that automatic syncs typically complete within minutes but can take several hours during high system traffic.